An editor at a greeting-card text generator can already read review cases in the company's bucket, but saving her reply is refused. A teammate suggests uploading it under the editorial team's separate encryption key.

That workaround would fail its purpose. In an Enterprise Frontier Safeguards (EFS) Amazon S3 bucket, a customer's responses belong under `review-responses/` and must use the bucket's default encryption, because Anthropic cannot read a response encrypted under another KMS key.

What she lacks is write permission. On top of her read access, her own IAM policy needs `s3:PutObject` on `review-responses/*`, and `kms:GenerateDataKey` and `kms:Decrypt` on the bucket's key.

The roles that the CloudFormation stack creates for Anthropic can read her responses once they are saved. None of those roles can write, change or delete a response.